**Where does effort go in a request? And what do I get on Opus 5.5 if I leave it alone?**

Effort is a per-request setting on the Claude API, and it sits inside `output_config`. It is one of the levers you can tune to bring latency down. In the Anthropic Python SDK, the relevant keyword arguments are:

```python
kw = {
    "model": "claude-opus-5-5",
    "output_config": {"effort": "medium"},
}
```

Claude Opus 5.5 defaults to medium effort. The Claude Cookbook's latency optimization notebook takes Opus 5.5 at medium as its baseline and tests three levels: `"low"`, `"medium"` and `"high"`. Because the value travels with each request, comparing levels on your own eval means changing that one string and rerunning the tasks.